# Choosing an Instruction Pattern for an Agent Skill

An Agent Skill can structure its instructions with several reusable patterns. Not every skill needs all of them, so pick the ones that fit the task.

**Does the output need a specific format?** Provide a template. Agents match concrete structures well, so a skeleton of the result is more dependable than a prose account of what it should look like.

**Is the workflow made of several steps?** Write an explicit checklist. It gives the agent a way to track where it is and reduces skipped steps, particularly where steps have dependencies or validation gates.

**Should the agent check its work before continuing?** Use a validation loop. The agent does the work, runs a validator, fixes whatever issues turn up and repeats until validation passes. Three kinds of validator qualify: a script, a reference checklist or a self-check.

**Is there a written standard but no checking script?** A reference document can act as the validator. The skill tells the agent to compare its work with that reference before finalizing.

**Is the operation a batch job, or destructive?** Choose plan-validate-execute. The agent first writes an intermediate plan in a structured format, then validates the plan against a source of truth, and executes only afterward.

| Need | Pattern |
|---|---|
| Specific output format | Template |
| Multi-step workflow | Checklist |
| Work checked before moving on | Validation loop |
| Work checked against a written standard | Validation loop with a reference document |
| Batch or destructive operation | Plan-validate-execute |

The last three rows differ in what gets checked. A validation loop examines work that has been done, while plan-validate-execute examines a plan before the operation runs.